The channel list of the Claude Tag API, a beta for Claude Enterprise organizations only, can lengthen while Claude Tag read-only mode is on. The mode refuses setting a channel up in claude.ai's administrative settings, yet three allowed actions can set one up as a side effect. They are using Claude in the channel for the first time, saving an allowed setting on the channel, and adding Claude to the channel in Slack, unless Claude is off there.